With prompt caching already in place, SWE-bench Verified still got ~24% cheaper in an Anthropic test on an Opus 5.5 baseline, through medium effort and limiting the agent's output to a few concise sentences. OfficeQA Pro, from the same baseline model, dropped ~72% in cost without a significant score change; there the levers were the Batch API and cutting oversized documents down to their most relevant sections. Both sets of changes were found by `/claude-api cost-optimize`, the cost audit command in Claude Code.